Drone inspection reports for a solar farm are assembled by a Rust service that has Claude describe panel defects. Wanting a record of each model request, the developer opens `Cargo.toml` and finds nothing related to monitoring.

The Anthropic Rust SDK offers OpenTelemetry tracing, which emits a span (a record of one operation) for each request. The SDK is added with a Cargo feature whose name carries a version:

```bash
cargo add anthropic --features opentelemetry-0_33
```

The `0_33` matters, because the OpenTelemetry crates have to match the version in the feature's name. Since this service doesn't use the OpenTelemetry SDK yet, it adds three crates, all at 0.33:

```bash
cargo add opentelemetry@0.33 opentelemetry_sdk@0.33 opentelemetry-stdout@0.33
```

This brings in the OpenTelemetry SDK with a console exporter, which prints spans to the terminal before the solar farm's observability platform is connected.